**Q: I usually skip `additionalProperties` in my JSON schemas since I think of it as optional. Fine to leave it out for Claude structured outputs?**

No. The Claude API requires `additionalProperties` to be set to false in a schema for structured outputs, the feature that makes Claude's reply follow a JSON schema sent in the request's `output_config` parameter. In a Python dictionary, the value is written `False`:

```python
EVENT_SCHEMA = {
    "type": "object",
    "properties": {
        "name": {"type": "string"},
        "date": {"type": "string"},
    },
    "required": ["name", "date"],
    "additionalProperties": False,
}
```

The setting keeps Claude from adding fields beyond the ones in `properties`. With this schema and Claude Opus 5 (`claude-opus-5`), a finished reply contains `name` and `date` and no other keys. On models later than Claude 5.5, a reply might not follow the schema, so check the response's `stop_reason`.